**The AWS SSO authentication loop in Claude Code**

The SSO authentication loop is a problem that can affect Claude Code on Amazon Bedrock, in which browser sign-in tabs keep appearing. It can arise when a corporate VPN or a TLS inspection proxy interrupts the SSO browser flow. A later request then discovers that the AWS credentials remain expired, so Claude Code runs the `awsAuthRefresh` setting again, and that run opens one more tab.